An auto-parts marketplace sorts seller listings into categories with the Claude API. The team scores the feature on a labelled dataset borrowed from a well-known benchmark, and some "mistakes" look odd: a brake caliper marked wrong because the answer key says "exhaust".

Wrong ground-truth labels, meaning errors in an eval's expected answers, cap the accuracy that can be measured, for reasons that have nothing to do with the model. A correct output scored against a bad label counts as a failure. Popularity is no protection, since widely used benchmarks routinely carry meaningful label error.

To check, the team samples ten cases and re-derives the expected answers independently, working out each category from the listing itself instead of reading it off the key. Any disagreement with the stored label points to error in the dataset, which limits the score regardless of the model or prompt being tested.